Anthropic's Revenue Operations (RevOps) team used Claude Code to turn work that typically takes months into days, Anthropic reports. Its example is one RevOps engineer who built an entire Salesforce application in under a week. That application included an org chart solution that would typically cost hundreds of thousands annually.